# Sequence: one candidate through the TRES Finance rollup gate

In Mode A, the `tres-rollup-review` skill of the TRES Finance plugin for Claude Code acts as a pre-create gate for candidate rollup rules proposed by the `tres-rollup-rules` skill. The impact check on a single candidate proceeds in this order.

1. **The rule goes to the engine unchanged.** Claude passes the candidate's rule object verbatim as `$rule` to the `subTransactionRollupRulePreview` GraphQL query. The object matches the create mutation's camelCase shape. It carries `internalAccountId` and `assetId`, gives `platform`, `balanceFactor` and `fees` as enum names like `OUTFLOW` and `ONLY`, and includes whichever of `methodIds`, `subtxType`, `minAmount`, `maxAmount` and the identifiers the rule sets.

2. **A missing preview triggers a substitute.** If `validate_query` or `introspect` confirms that the org's MCP schema lacks that query, Claude runs one `subTransaction(... excludeRollups: true ...)` query with all of the rule's filters and selects just `totalCount`. That number still includes the incomplete period and buffer tail, making it slightly less precise, so it is reported with that caveat and a `~` prefix.

3. **Zero ends the candidate.** A `subTransactionCount` of 0 earns a DROP, described as "matches 0 sub-txs as configured". In Mode B, the standalone review, the same result is a blocking flag. The skill asks Claude to say which filters emptied the match; an inverted date range, `minAmount > maxAmount` and an identifier on the wrong direction are the common ones.

4. **Evidence is attached and nothing is changed.** Each flag cites a count, a date, a config value or a transaction hash. The skill runs no mutations and offers no new rollups or optimizations, since proposing those is the work of `tres-rollup-rules`.